**`{ value }` from `settings.read` when Claude Code is the reader**

`{ value }` is the return a mod's `settings.read` hook uses to change settings. When Claude Code itself is reading them (v2.1.304 or later), each key the hook changed has its whole value replaced in the session's merged settings, provided the new value fits that key's schema. Two limits apply. Any key left out of `value` is unset, so start from the `value` that `next(e)` resolves to. Also, a key that Claude Code reads from each source separately, such as `env`, can't be changed this way; the edit has no effect.